**Q: Which tools does an agent see after connecting to the viaNexus vAST MCP server?**

The viaNexus vAST listing in the Claude marketplace names six tools for its MCP server:

- `current_date`
- `get_rule`
- `create_rule`
- `delete_rule`
- `search`
- `fetch`

Three of the six have "rule" in their names: `get_rule`, `create_rule` and `delete_rule`. The names `search` and `fetch` match how viaNexus describes data access, which is that agents search and fetch bundled NexusCore reference data alongside premium NexusEdge partner datasets. The remaining tool is `current_date`. vAST is short for viaNexus Agentic Service Technology, which powers the server.